On her first day with an unfamiliar codebase, a contractor wants to check her changes against the team's incident records. She isn't sure which monitored service the repository belongs to, and she would rather not look it up every time.

With PagerDuty Pre-Commit Risk Score, a plugin made by PagerDuty, she runs `/risk-score` on the new repo. The plugin needs to map the repository to a PagerDuty service, and it has two ways to do so. It auto-detects the service by matching the repo name, or it lets her pick the service from a list.

After that, the plugin caches the mapping between repo and service, which PagerDuty says makes subsequent checks instant. She does need a PagerDuty API key, since the plugin requires one.